Scheduled jobs are one example of how a harness, the code that runs the model, can check on Claude Fable 5 asynchronously. The harness looks in on a run in place of blocking until the work is over. This restructuring is worth considering because Claude Fable 5 requests on hard tasks can last many minutes at higher effort settings, particularly when the task calls for gathering context, building, and self-verifying, and autonomous runs can extend for hours.